A developer at a training company wants to list which documents Claude read in Cowork, what it generated, and which skills were in play. She looks for separate fields for each and finds none in the transcript.

In Compliance API session transcripts for Claude Enterprise, this material sits inside other blocks. File names and text file contents appear through tool-call inputs and outputs. Artifacts, the content that Claude generated, appear inside tool-call inputs. Both hold for local sessions (users' machines) and remote sessions (the cloud), so her parser should read `tool_use` inputs and `tool_result` text, which are truncated to 10,000 bytes each by default.

Skill content differs by family. Remote transcripts include it. Local transcripts include it when the client sends it as message content, and it is not distinguished from other user text, so she cannot count on a marker to separate it.